**`$client->models` in PHP: two checks for API version 2026-10-21**

`$client->models` holds the non-beta `list()` and `retrieve()` methods of the Claude PHP SDK, and both lose their `betas` parameter on API version `2026-10-21`. First, a named `betas:` argument throws `Error: Unknown named parameter $betas`; send betas through `$client->beta->models` instead. Second, in calls that pass arguments by position, `workspaceID` and `requestOptions` each move up one place.

```php
$page = $client->beta->models->list(betas: [$beta]);
```